Before launching an expense-sorting agent, a developer has built a spreadsheet of security settings and is comparing it line by line with her configuration. She would like a tool to do the comparison without touching anything.

The Claude API skill that ships with Claude Code has a command for Claude Managed Agents (beta):

```text
/claude-api managed-agents-secure
```

It checks an agent, its environments and its vaults against Anthropic's guide to securing a Managed Agents deployment. The command changes nothing. Its report lists each setting to change together with the recommended value, along with the questions that only she can answer, so applying any fix remains her job.

To prepare, she updates Claude Code and sets up the `ant` CLI for the agent's workspace.